**Q: I already have an OAuth client ID and secret for my MCP server. Where do they go in the MCP Inspector, and will the secret end up in git if I commit `mcp.json`?**

They belong in the server's catalog entry. `oauth.clientId` is the OAuth client ID for a static client, and `oauth.clientSecret` is the secret for a confidential client. `oauth.scopes` holds the scopes to request, written as one string rather than an array.

The Inspector keeps `oauth.clientSecret` in its secret store, not in the file, so a catalog it has saved doesn't carry the secret. That store is the OS keychain when one is reachable. Without a keychain, it can be `~/.mcp-inspector/secrets.json`, which is unencrypted unless you supply a key.